**Container checkpointing**

Checkpointing is what happens to a code execution container on the Claude API after about 5 minutes of inactivity, including containers used for programmatic tool calling. A checkpointed container is restored when a request sends its ID. Restoration has one condition: the request must arrive within 30 days of the container's creation, since the container expires at that point. In the Python SDK, the ID goes in as an argument to `client.messages.create`:

```python
container="container_xyz789"
```